A developer at a software consultancy has a Python tool that registers plugins for clients through the beta plugins methods. It imports specific error types so it can show friendly messages such as "that name is already used". After an upgrade of the Anthropic Python SDK, those imports no longer resolve.

Version 2.21.0 (2026-12-14) moved them when it added plugins outside beta. For beta callers, the errors and details types for these codes lost their Beta prefix and left the beta namespace:

```
plugin_name_taken
registration_pending
scan_failed
scan_pending
skill_name_taken
unsupported_charset
```

He should import the unprefixed types from outside the beta namespace. One more change affects the tool: a plugin installation setting's target no longer has an `organization_member` variant, so any code that builds or expects that variant has to be removed.